Five versioned Claude Opus names map to their own Claude API model IDs: Opus 5.5 is `claude-opus-5-5`, Opus 5 is `claude-opus-5`, Opus 4.8 is `claude-opus-4-8`, Opus 4.7 is `claude-opus-4-7`, and Opus 4.6 is `claude-opus-4-6`. "Opus 5" deserves care. It names the model `claude-opus-5` specifically and does not stand for the newer Claude Opus 5.6, whose ID is `claude-opus-5-6`.